**Local scheduled tasks and SSH file attachments in Code**

Local scheduled tasks reached the Code tab in Claude Desktop v1.44121.1 (2026-09-02) for third-party (3P) deployments. The addition included the `/schedule` command and the Scheduled page, matching what Cowork already offered. The same release gave 3P users a second Code capability, the ability to attach files in SSH Code sessions.